**App tools in the NetSuite listing for Claude**

`ns_selector_app`, `ns_report_filters_app` and `ns_prompt_library_app` are the three app tools in the NetSuite listing of the Claude marketplace. Each name opens with `ns_` and closes with `_app`, with selector, report filters or prompt library in between. They are the final three entries in the listing's set of 17 tools for connecting Claude to NetSuite data.